During code review at a landscape design firm, someone proposes deleting a line that looks redundant. The service collects planting plans made by a Claude agent, and the reviewer reasons that the C# SDK's beta methods already attach their own header, so naming one by hand is clutter.

The line has to stay. Methods under `client.Beta` do add their beta header themselves, but listing the files of one Claude Managed Agents session has an extra requirement. The `ScopeID` filter, which narrows the list to a single session, needs the `Betas` value `managed-agents-2026-04-01` in the same request:

```csharp
var files = await client.Beta.Files.List(new()
{
    ScopeID = session.ID,
    Betas = ["managed-agents-2026-04-01"],
});
```

Any call to `client.Beta.Files.List` that sets `ScopeID` to a session's ID should carry both properties together.